**`ToolParam.InputExamples` (Anthropic Go SDK)**

`InputExamples` holds example inputs for a custom tool sent to the Claude API from Go. The field lives on `anthropic.ToolParam` and has type `[]map[string]any`, a slice in which each map is one example input. It is available without the beta namespace or a beta header. For a tool that takes an `order_id` string, a single example looks like this:

```go
InputExamples: []map[string]any{{"order_id": "A-1001"}},
```